Dispatchers at a snowplow contractor ask an agent where each truck is, and the agent queries a GPS vendor's server. During storms that server sometimes accepts a request and never replies. The developer's stopgap is a script that watches for quiet sessions and pages him at night.

The fix belongs in the worker. With Claude Managed Agents (beta), when a self-hosted worker wraps an MCP (Model Context Protocol) server, set a timeout on the MCP client. Without one, a hung tool call yields an error tool result only when a backstop fires:

| SDK | Backstop | Fires after |
| --- | --- | --- |
| TypeScript | The MCP SDK's default request timeout | About a minute |
| Python | The worker's tool call limit | 325 seconds |
| Go | The worker's tool call limit | 325 seconds |

A client timeout shorter than these values means a dispatcher's question no longer waits on the backstop when the GPS server freezes.